**Q: In the Vertex AI course on Claude Academy, why is it so easy to put vector search and BM25 behind one class?**

The two index classes expose nearly identical APIs. In the multi-index RAG pipeline from the course on Claude with Google Cloud's Vertex AI, `VectorIndex` handles semantic search with embeddings and `BM25Index` handles lexical keyword search, yet both offer the same pair of methods, and those methods work the same way:

- `add_document()` adds a text chunk to the index.
- `search()` returns chunks along with their scores.

Each index is implemented independently, but code that calls them can treat them alike. That consistency is what makes it straightforward to wrap both in a single `Retriever` class, which calls the same two methods on whichever indexes it holds.